**My understanding was that vaults only work if you call Anthropic's own Claude API directly. Still true?**

No, the Claude API is one of three options. Vaults, which store an end user's third-party credentials so that a session can reference them by ID, are offered through Claude Managed Agents on these platforms:

- Claude API
- Claude Platform on AWS
- Claude Models on Google Cloud (Anthropic managed)

The status is beta on all three, and it covers all models. Note the qualifier on the Google Cloud entry: it refers to the Anthropic managed offering. Whichever platform you use, vaults require the beta header `managed-agents-2026-04-01`.